**Blocking Opus without maintaining an allowlist**

*I assumed the only way to hide Opus in Claude Desktop on third-party (3P) was to list every allowed model by hand. Then I'd have to edit the list whenever our provider adds something.*

There is a deny list for this. From Claude Desktop 20.10192.0, `deniedModels` turns off the Claude models you name and keeps all the rest available, including models your provider adds later. This configuration switches off every Opus model:

```json
{
  "deniedModels": ["opus"]
}
```

Get your devices onto 20.10192.0 or later before you rely on it, since an earlier version doesn't recognize the key.